A developer at an online travel agency builds the internal dashboard that department heads check each week. To fill an adoption tile, she sends around a survey asking engineers whether they used Claude Code and asking marketers how they used claude.ai. Few people answer, so the tile is mostly guesswork.

The Analytics APIs supply reports on both subjects. They report either Claude Code use or how people use Claude in Claude Enterprise, the kind of organization meant for Claude apps such as claude.ai. Her engineering question falls under the Claude Code reporting, and her marketing question falls under the Claude Enterprise reporting. The order of work is to get a credential first (Admin API keys and tokens are what programs use to manage an organization), then call the API for the job. For a manual look at Enterprise use, the Analytics dashboard at https://claude.ai/analytics shows how people use Claude.